"Cache S2S Tokens" is the first best practice in the Zoom plugin's OAuth token lifecycle guide. S2S OAuth is a Zoom flow whose access tokens last 1 hour and come without a refresh token. The guide recommends storing the token in Redis with a TTL (time to live) that is 10 seconds shorter than the token's lifetime:

```javascript
await redis.setex('zoom_token', expires_in - 10, access_token);
```

Requesting a new token on every API call is marked as the wrong approach.